An older math-homework checker has a settings table that assigns each grade level a fixed number of tokens for reasoning. The developer now porting it to a current Claude model wonders what numbers to enter.

That table belongs to extended thinking, the manual `budget_tokens` mode on earlier Claude models. The current lineup uses adaptive thinking, in which the model decides how much to think and the effort parameter steers it. The table should therefore map grade levels to effort levels such as `medium` or `high`.

Adaptive thinking is always on for Claude Fable 5.2, Claude Opus 5.6, and Claude Sonnet 5.6. On Claude Fable 5.2 it is the only thinking mode and can't be turned off. Claude Haiku 5.5 also has adaptive thinking, but it is not marked as always on.